**We deploy to two clouds: Claude Models on Google Cloud (Google managed) and Microsoft Foundry (hosted on Anthropic). Should I maintain separate model allowlists for thinking between tool calls?**

A single allowlist covers both. For interleaved thinking, the name for Claude's reasoning between tool calls, the two platforms have the same Messages API support list.

Seventeen models are Available:

* Claude Fable 5.2, 5.1 and 5
* Claude Mythos 5.2, 5.1 and 5
* Claude Opus 5.6, 5.5, 5, 4.8, 4.7 and 4.6
* Claude Sonnet 5.6, 5.5, 5 and 4.6
* Claude Haiku 5.5

Two more, Claude Opus 4.5 and Claude Haiku 4.5, are in beta. They interleave only with the deprecated extended thinking plus the `interleaved-thinking-2025-05-14` header. Don't reuse the allowlist for Microsoft Foundry (hosted on Azure), whose list is shorter.